**Do Zoom's report endpoints share a scope pattern, or do I have to look up each one from scratch?**

They share a pattern. The partner-built Zoom plugin in anthropics/knowledge-work-plugins includes a granular OAuth scopes reference that maps Zoom API endpoints to permission strings, and every row of its Zoom Meeting Reports table is a read scope shaped like `report:read:<resource>`. Only the resource name changes from endpoint to endpoint, so that part still needs a lookup. The suffix is always present: report scopes are listed in `:admin` and `:master` forms only, and no unsuffixed version appears. "Get telephone reports" shows the shape:

```
report:read:telephone:admin
report:read:telephone:master
```